Interpreting a member's limit (`amount`) or spend (`period_to_date_spend`) in the Anthropic Terraform provider's spend-limit report takes two more facts: the time span and the unit. The span is "daily", "monthly" or "weekly". The unit is the organization's billing currency, given as an ISO 4217 code. Each row of `items` carries them as `period` and `currency` in the `anthropic_beta_effective_spend_limits` data source, part of a provider that is in public beta.

```hcl
data "anthropic_beta_effective_spend_limits" "report" {}

output "units" {
  value = [for row in data.anthropic_beta_effective_spend_limits.report.items : [row.period, row.currency]]
}
```